Go 1.26.11 is the minimum version for compiling the Claude API's command-line tool from source. With that toolchain or a later one in place, two commands cover the job. The first installs the binary into `$(go env GOPATH)/bin`, and the second, needed only when that directory is missing from `PATH`, appends it:

```bash
go install github.com/anthropics/anthropic-cli/v2/cmd/ant@latest
export PATH="$PATH:$(go env GOPATH)/bin"
```

The tool built this way is the `ant` CLI.